**Create new agent: where attaching an MCP tunnel starts**

**Create new agent** is the option that makes the Model Context Protocol (MCP) server list editable when you create a Claude Managed Agents session in the Claude Console. To attach an MCP tunnel (research preview):

1. Create a session at `platform.claude.com/sessions` with that option selected.
2. Click **MCP server** under **MCP servers** and choose the tunnel in the dropdown.
3. Enter the **Subdomain** your proxy routes to one server and the **Path** that server expects.
4. Read the exact URL from **Resolves to**.